**An unfamiliar role turns up in a quarterly review**

While tidying an AWS account, a developer at a meal-kit delivery service finds a role called `AnthropicVerification`. A colleague created it months earlier, when linking the account in Anthropic's Verification Portal. The developer would like it gone but worries about breaking the link.

That role is the verification access granted to Anthropic, and it can be removed at any time. The steps are on the account's page in the portal, under **How to revoke**. Afterward the account remains a linked cloud account.

One thing does stop working. An AWS account or a Google Cloud project whose access has been revoked can't be refreshed in the portal until the access is granted again. If the team expects to refresh the linked account, it either keeps the role or plans to restore the access first.